Two vendor contracts can each mention a 12-month cap and still leave the parties in completely different positions. One may limit only direct damages while consequential damages stay uncapped, and the other may set an aggregate 12-month cap. A reviewer therefore needs to ask whether the cap reaches all liability or just direct damages, then record how each kind is handled. That check is the first dimension of the liability cap procedure that the vendor-agreement-review skill, in the commercial-legal plugin of Anthropic's claude-for-legal repository, gives Claude.